**We turned off Claude Code's auto-updater, but we'd still like plugins to update on their own. Possible?**

Yes, those two things can be separated. The environment variable you want is `FORCE_AUTOUPDATE_PLUGINS`, which arrived in Claude Code 2.1.2 on January 9, 2026. It was added to allow plugin autoupdate even when the main auto-updater is disabled. That fits your arrangement: the main auto-updater for Claude Code stays off, and plugins are still allowed to update automatically. Type the name carefully, because unlike variables such as `CLAUDE_CODE_TMPDIR`, this one has no `CLAUDE_CODE_` prefix. It needs version 2.1.2 or later, which `claude --version` will confirm.